**Decision guide: which Claude Desktop deployment are you preparing?**

The Claude Desktop notice "Claude may stop connecting to some older servers" announces a security change for HTTPS and SSH servers that support only older encryption. Two administrator questions depend on the deployment: whether the notice can be hidden, and where to find the list of allowed hosts, whose servers need checking. The guidance applies to Claude for Government and to Claude Desktop on third-party (3P).

**If you run Claude for Government**

- Hiding the notice: there is no admin portal setting for it. It clears by itself within 24 hours of appearing.
- Finding the hosts: open the admin portal and go to **Settings > Config > Sessions and access > Allowed network hosts**. The list can differ from one organization or directory group to another.

**If you run 3P**

- Hiding the notice: set `disableConfigDeprecationWarnings` to `true` in the configuration source that your devices use. This suppresses the notice and the app's other deprecation warnings until their last 24 hours.
- Finding the hosts: look in your configuration for `allowedEgressHosts`. The setting's earlier name is `coworkEgressAllowedHosts`, so search for that as well.

**If you run 3P with the Enterprise Admin Console**

- Hiding the notice: users in this deployment don't see it. The security change applies to them all the same, so the servers still need to be checked.
- Finding the hosts: go to **Organization settings > Desktop 3P > Capabilities > Allowed egress hosts**.